A tutoring product keeps long-term notes about each course for its agent to reuse. The agent began saving wrong notes, so the developer froze it. Half an hour later, the notes have changed again.

Those notes live in a memory store, and memory store writes are among the things a pause doesn't stop on a self-hosted Claude Managed Agents server. The worker's token can write for up to an hour, even when the agent's `status.type` already reads `paused`. That status covers only what the server has recorded about the agent's own sessions.

The developer should take two actions. First, carry out all the steps for stopping the sandbox, not only some of them. Second, audit memory changes to see what was written, including anything saved after the pause request.